To add a dry-run mode, a developer at a chain of escape rooms needs to know which calls in a labeling script alter anything. The script marks Claude projects by venue.

The script uses project tags in the Admin API, a beta under the header `ce-project-tags-2026-10-09`. A tag pairs a tag key (the category, such as venue) with a value. Just two of the endpoints write data, both under `https://api.anthropic.com/v1/organizations/apps`:

```
POST /project_tag_keys/{project_tag_key_id}/values
POST /projects/{claude_project_id}/tags
```

The first, Add Project Tag Value, puts a new value on a tag key's list. The second, Update Project Tags, sets or removes tags on one project. The other four project tag endpoints are `GET` requests, so the dry run skips these two calls and logs what it would have sent.